The worked example for the review-reputation skill, in Anthropic's small-business plugin, shows an owner correcting a draft. Before approving the reply to a Jul 12 one-star Google review about a nine-day parts wait, Ray Okonkwo changes "we've changed how we order parts" to "we now order the part before the tech leaves," because that is what actually changed. The correction is then recorded in the voice profile notes.